**Q: Doesn't the design agent in the Feature Dev plugin just hand back a single plan?**

It offers more than one. In the Feature Dev plugin, listed in the Claude marketplace, the design agent is named code-architect, and it proposes multiple implementation approaches with clear trade-offs. You therefore see several ways the feature could be built, along with how they compare. Architecture design is the fourth phase of the plugin's 7-phase workflow, coming after discovery, codebase exploration and clarifying questions, and directly before implementation. The code-architect agent is one of three in the plugin, alongside code-explorer and code-reviewer.